**Starting small with prompt testing**

A developer who wants to begin testing Claude prompts on a small scale and grow later faces many possible designs and a range of open source and paid tools. What helps is knowing the process underneath them: drafting a prompt, building a dataset of sample inputs, running the prompts through Claude, scoring the answers with a grader, and revising before another run. These five steps are the core of a typical prompt evaluation (eval) workflow, and understanding them supports scaling up when the need arises.